One setting reaches every `http` entry in `managedMcpServers` when an administrator turns on file uploads or file downloads in Claude Desktop on 3P, a feature of version 19.28495.1 or later. Suppose the list holds two `http` servers named `internal-search` and `ticketing`: a single key covers both, so nothing is added to either entry. The keys belong in the managed configuration outside the server entries, and their names are `mcpFileUploadsEnabled` for sending and `mcpFileDownloadsEnabled` for saving.